A travel agency's operator already set up its self-hosted Claude Managed Agents server so that agents obtain their own tokens for a flights MCP server. Now a developer asks for a car rental MCP server as well, and wonders whether the earlier work covers it.

The operator's setup for workload authorization grants (beta), which get each agent an OAuth access token, is done once for each MCP server. For car rentals, the operator repeats five steps in order:

1. Have the owners of the authorization server and the MCP server set up their servers to accept grants.
2. Check that the steps fit the server, by listing agents and reading the log.
3. Allow the hosts under `mcp.allowed_hostnames` and list the authorization server in the settings file.
4. Check all host entries.
5. Restart the servers.

The agent's developer has separate steps, done for each agent that calls the MCP server.